To read the list of dropped thinking blocks from a Claude API response, a Go or C# program uses `InputTransformations`, a Java or PHP program uses `inputTransformations`, and Python uses `input_transformations`. The beta request settings that govern mismatched thinking follow the same casing pattern. Go and C# write `PrefixMismatchBehavior` and `BlockBinding`, while Java and PHP write `prefixMismatchBehavior` and `blockBinding`. These correspond to the API's `prefix_mismatch_behavior` and `block_binding`, which need the `thinking-binding-controls-2026-08-01` beta header.